**Checking what the Python SDK sends over the wire**

A contributor to anthropics/anthropic-sdk-python who wants to verify the SDK's behaviour is told to look at the outgoing HTTP request and its headers. The repository's CLAUDE.md, a guide for human and AI contributors, sets this out under the rule "Go through the public API." The test calls the SDK as a user would and replaces only the HTTP layer with a mock. For that mock, the guide offers a choice between `respx` and an `httpx2.MockTransport`.